A veterinary clinic's intake agent looks up a pet's vaccination record, then checks open appointment slots. It runs on Claude Sonnet 5.5 with `"thinking": {"type": "between_tools"}`, the value that stops this model from reasoning before it responds. The developer still found blocks of type `thinking` in the responses, assumed they were leftovers, and wrote a filter that drops them before the next request.

That filter should be removed. Under `"between_tools"`, Claude Sonnet 5.5 writes short notes between one tool call and the next. These notes are progress updates, and the Claude API delivers them as `thinking` blocks that hold summary text. They are not up-front reasoning, so the setting is working as intended. When the agent continues the conversation, it sends those blocks back unedited, together with everything else from that turn.